A prompt such as "Summarize this customer feedback in 2 sentences" limits length by sentence count. On the Claude API, that kind of limit, or one stated in paragraphs, works better than requesting a specific number of words or a word cap, because LLMs count in tokens and not in words. Such limits, along with direct requests for concision or reduced verbosity, make up the latency tactic of asking for shorter responses.